**Can an MCP App in Claude embed a site by IP address or an internal hostname?**

No. Certain hosts are refused in `_meta.ui.csp.frameDomains`, the field where an MCP App declares the origins that its view embeds, however you write the entry. Examples of what Claude refuses include:

- IP addresses
- Private-network names, such as `app.internal`
- Anthropic's own domains
- Wildcards that span a suffix shared by unrelated parties, such as `https://*.co.uk`

These are examples, so other hosts can be refused too. Adding a port or changing the entry's form doesn't get a refused host accepted. With a custom connector, which a user adds to Claude by URL, one refused origin keeps the whole view from opening, so delete that origin from `frameDomains`.